Priya maintains a billing service and is about to merge a refactor that touches forty files. Her only teammate is on leave, and she wants something more thorough than rereading her own diff a third time.

Ultrareview in Claude Code fits this moment. It is a deep, multi-agent code review that finds and verifies bugs in a branch or pull request before the merge. Priya starts it from her Claude Code session, signed in with her claude.ai account:

```text
/code-review ultra
```

Claude Code then launches a fleet of reviewer agents in a cloud sandbox. The work runs as a cloud session on Anthropic's infrastructure rather than on her laptop.

Priya should keep in mind that ultrareview is a research preview. The feature itself, its pricing and its availability may change based on feedback.